A procurement manager at a software company sees two puzzles in the Claude spending figures for Slack. A channel hit its cap sooner than the company's negotiated rate would suggest, and usage covered by promotional credit appears as $0.00.

Both follow from how Claude Tag (Claude in Slack, for Team and Enterprise plans) measures spend. Its spend limits are enforced at list price and reset each month. Negotiated discounts apply on the invoice, so a limit should be sized in list-price terms even when the final bill will be lower.

Promotional-credit usage shows as $0.00 on the Usage page, where the limits live, so that page understates activity while credits are in play. To see what that work amounts to, the manager should read the **List price** column on the Analytics page instead.